Claude Managed Agents (beta) is not eligible for zero data retention, abbreviated ZDR. A single exception exists: self-hosted Managed Agents under Legacy ZDR. Sessions in Managed Agents are stateful resources, which means that they keep state over time, and a session's transcript persists until you delete it.